**`id`, `course_id` and `course_title` in a `BetaAcademyEnrollment`**

`id`, `course_id` and `course_title` identify a Claude Academy enrollment and its course in the `BetaAcademyEnrollment` objects returned by the Claude API's beta List Academy Enrollments endpoint. `id` is the enrollment's tagged ID and starts with `acen_`. `course_id` is the course's ID and starts with `acco_`. `course_title` is the course's current title in English, or null when the course is no longer offered to the organization. The endpoint is for Claude Enterprise organizations only, not Claude Platform (Claude Console) organizations or those with HIPAA readiness enabled.

```json
{
  "id": "acen_01HXYZABCDEFGH",
  "course_id": "acco_tk9do23ky8ac",
  "course_title": "Claude Code 101"
}
```